An IT administrator at an architecture studio has heard that the company's Standard and Premium seats for Claude Enterprise are changing. He has searched the settings for a button that starts the switch and can't find one.

He doesn't need to start it. Anthropic performs the Claude Enterprise seat migration manually. On the migration date, Anthropic converts every Standard and Premium seat in the organization to a Claude Enterprise seat, and no admin action is required to trigger the change.

His time is better spent warning the staff. The transition causes a disruption: users may not be able to access Claude while Anthropic is moving the organization to the new consumption model. Architects who plan to draft proposals with Claude on migration day should know that it may be unavailable during the switch.